Sometimes a group of Claude Enterprise members needs access that departs from the organization-wide default. The difference might be in features (whether Claude Code or Cowork is on), in the Claude models available, in the connectors reachable and whether writing through them is allowed, or in the admin actions permitted. All four are set through a custom role, with the admin actions applying to a custom admin role. Members still on a built-in role aren't affected by these settings.